`/v1/files/{id}` is a path that two operations of the Claude Platform Files API have in common, so the HTTP method decides what happens. A `GET` on it returns the metadata of the file with that ID, and a `DELETE` on it removes the file. Both apply to files handled for Claude Managed Agents sessions. The TypeScript SDK gives each its own method:

```ts
await client.beta.files.retrieveMetadata(id); // GET /v1/files/{id}
await client.beta.files.delete(id);           // DELETE /v1/files/{id}
```